**On Google Cloud with the Anthropic managed option, where do the project and workspace go when I list agents? A header?**

Both go in the URL. On Google Cloud (Anthropic managed), the List Agents request of the Managed Agents beta targets `claude.googleapis.com`, with the project and workspace ID as path segments ahead of `/invoke/v1/agents`:

```bash
curl https://claude.googleapis.com/v1/projects/$ANTHROPIC_GOOGLE_CLOUD_PROJECT/locations/global/workspaces/$ANTHROPIC_GOOGLE_CLOUD_WORKSPACE_ID/invoke/v1/agents \
    -H 'anthropic-version: 2026-10-21' \
    -H 'anthropic-beta: managed-agents-2026-04-01' \
    -H "Authorization: Bearer $(gcloud auth application-default print-access-token)"
```

The location segment in this request is `global`. For authentication, the `Authorization` header carries a bearer token, and that token is the gcloud access token printed by `gcloud auth application-default print-access-token`.